Priya builds the backend for a small logistics startup and lets a coding agent write much of her code. Her worry is timing: by the time she reviews a commit, a wrong assumption is already in the repository's history. She wants something to check the work earlier.

Verity by Codacy, a plugin listed in the Claude marketplace, is aimed at that stage. Its listing calls it "a pair programmer for coding agents." According to the listing, Verity works alongside the agent and catches three kinds of problems before the code reaches Git: logic errors, intent gaps and security flaws. It then hands the fix back. For Priya, the review would happen while the agent is still working, ahead of the commit. The plugin's marketplace page has an "Add to Claude" link for adding it.